Keeping a business owner informed rather than alarmed is the goal when Gmail authentication fails during a briefing. The prescribed handling drops only the Watch List section, adds the line "Gmail — auth error; Watch List unavailable this run" to the appendix, and delivers all other sections unaffected. Claude receives this instruction from the business-pulse skill, part of Anthropic's small-business plugin, whose gotchas file presents it as the Good response to a Gmail auth failure mid-pulse.